**Q: We told a few engineers to rethink their work with AI and the effort fizzled within no time. Has anyone at DoorDash explained why that happens and what fixes it?**

Andy Fang, DoorDash's co-founder, described seeing this in the beginning. He told Boris Cherny that people asked to reimagine their work with AI while staying inside the confines of their normal job, with all the same processes to get through, give up pretty quickly. What worked really well at making people feel safer had two parts. Teams received a token budget to reimagine things with AI, and they were asked to raise to their cross-functional leadership team whatever was hindering them outside of just generating code.